**Running `claude -p` from inside a Claude Code self-hosted session**

*A script in our repo shells out to `claude -p`. Can it call the model when it runs inside a session on our runner?*

It can if you enable `--nested-model-access [bool]` (environment variable `SELF_HOSTED_RUNNER_NESTED_MODEL_ACCESS`), which is off by default and requires Claude Code v2.1.327 or later. Commands in a session can then run `claude -p` and call the model as the session's owner. You must also pass `--nested-model-allow`, the list of model IDs that calls are forwarded to.

Weigh three cautions first. The calls can bill usage credits without asking. They stay out of the session's record. And keeping people's access apart requires running their sessions as separate Unix users. Self-hosted environments are in public beta on Team and Enterprise plans.